**Q: My Zoom Probe SDK permission request errors out and I get no stream. The page is served over plain `http://` for now, but that shouldn't matter, right?**

It does matter. The Probe SDK troubleshooting guide in the Zoom plugin (part of Anthropic's knowledge-work-plugins repository) says that when a permission request returns an error, or no stream comes back for diagnostics, you should confirm the page runs in an HTTPS/secure context. It names three insecure situations to rule out: `http://`, mixed content, and a blocked iframe permissions policy. The guide lists two further checks for the same symptoms: camera and mic permissions must be granted at the browser level, and the device must not be locked by another app.